Being kept does not by itself earn a change the strongest label in an eval-based latency search on a Claude API workload. Until a kept change has met the eval, its diff is tagged *quality not checked*, and the same holds for changes whose options-table status is dropped or can't tell. After meeting the eval, all three are tagged *measured*, so a dropped change can carry that tag too. A diff for a lever with the status "not tried" is tagged *proposed*.